**Quick sanity check: we want connector skills to stay off in Claude Code, but we plan to enable Plugins and skills for our Enterprise org sometime in spring 2027. Those two are independent, yes?**

Don't assume so. January 21, 2027 is when MCP skills (skills served by MCP servers) turn on by default for Team and Enterprise members who sign in to Claude Code with `/login`. If your organization turns on the **Plugins and skills** setting after that date, the **Skills over MCP** setting, which controls skills from connectors, can turn on too.

After you enable **Plugins and skills**, open **Organization settings > Connectors** and confirm that **Skills over MCP** is still off.